To stay lean, a board-game publisher's developer made the Claude approval server reject oversized bodies with HTTP `413`. He assumed that a deliberate "too large" answer is a polite refusal, unlike a crash, and that trouble with artwork uploads could never affect ordinary chat.

Both assumptions are wrong for Inference hooks, the Claude Enterprise feature that holds requests until an AI security server returns an allow or deny verdict. Its circuit breaker stops enforcement after sustained webhook failures attributable to that server, and an HTTP `413` from the server counts as a failure.

There is also only one breaker. Failed prompt checks, failed tool call checks, and failed file checks (a beta capability) all count toward it, and a trip stops checks of every kind. He should treat the file handler's errors as seriously as the prompt handler's, because enough of either can suspend all inspection.